A site reliability engineer named Devon has a shell-scripting skill whose main rule is shown only as a sample: `ps | grep api`. He wants pull request reviews to check scripts against it, so he adds `@.claude/skills/shell-review/SKILL.md` on its own line in the root `REVIEW.md`, the file of review-only instructions for Code Review. That include works only when `REVIEW.md` is read from a protected branch.

The sample alone won't carry the rule. Code Review alters characters such as backticks, square brackets, pipes and `@` in an included skill's text, so the pipe arrives as ¦. Any rule in `SKILL.md` that depends on those characters should also be spelled out in words. Devon keeps the sample and adds a sentence:

```markdown
Filter process lists by piping the output of ps into grep, as in `ps | grep api`.
```